Before a planning meeting, Omar, a product marketer, has to brief his director on ten competitors. His habit is to open each company's site, highlight the relevant passages, paste them into a scratch document, and then rewrite the pile into something readable. The pasting takes most of the afternoon.

Web research that has to end in a deliverable is one of the jobs Claude in Chrome handles. It lets Claude read, click and navigate sites in the Chrome browser, so Claude can open ten tabs, pull what is on each, and turn the material into a brief with no copy-paste. Omar describes the task in Claude Cowork, naming the ten sites and the brief he wants. Claude gathers the content in the browser and then builds the brief back in Cowork, all in the same conversation.